**`view` in List Memories (Amazon Bedrock)**

`view` is an optional query parameter of List Memories in the Claude API beta on Amazon Bedrock, with the type `BetaManagedAgentsMemoryView`. It decides whether each memory in the response includes its `content`. The default, `basic`, sets `content` to `null`. The value `full` includes the content and caps a page at 20 items.

```
GET /anthropic/v1/memory_stores/{memory_store_id}/memories?view=full
```